**Calling Claude through Bedrock's `InvokeModel` API in PHP**

Code that uses Claude through the `InvokeModel` API on Amazon Bedrock is on the `bedrock-runtime` path. The Anthropic PHP SDK offers a choice of two static creation methods there: `::withCredentials()` or `::fromEnvironment()`.

```php
use Anthropic\Bedrock\Client;

$client = Client::fromEnvironment();
```

Both methods belong to `Anthropic\Bedrock\Client`. That plain `Client` class is the right pick for `InvokeModel`, not the `MantleClient` class, which targets `bedrock-mantle`.